**When one request per run is not enough**

Tasks, subscriptions, and elicitation in the Model Context Protocol are flows that span one session, and a series of commands aimed at the same server also benefits from a lasting connection. The MCP Inspector CLI client does not offer that, since each run ends after the one request named with `--method`. The tool for these cases is the mcpdo connection client, which connects a single time and holds the connection open from one command to the next.